**The organization that was picked never appeared**

An administrator on Claude Platform selects a new organization in the Verification Portal's prompts, skips the terms, and later can't find it. That outcome is expected. Creation usually happens at the moment of accepting the terms for Enterprise Frontier Safeguards, the beta program being set up, and acceptance is something that the company can't undo itself. The two exits that bypass acceptance, **Finish without terms** and **Cancel**, both leave a new organization uncreated.